Two co-founders of a logistics startup are buying a Claude Team plan for their staff. Both want to hold the top position on the account, and they also assume that this top account is an administrative extra outside their seat count. Neither assumption holds. A Claude Team or Enterprise organization can have only one Primary Owner, the role that alone can provision new seats, request data exports and request Primary Ownership transfers. The Primary Owner seat also uses one of the plan's licenses, so it must be included when they count seats. The workable arrangement is for one founder to be Primary Owner and the other an Owner, a role that can pay invoices, change billing methods, enable integrations and modify roles.